An online furniture shop asks an agent to fix typos in its product catalog. The developer attached the catalog to a Claude Managed Agents (beta) session as a `file` resource and wrote, "Correct the spelling and save over the original." The original never changes.

That is by design: files mounted as `file` resources, which live under `/mnt/session/uploads/`, are read-only. The agent can read the catalog, but it writes modified versions to new paths.

The prompt should name a destination. The agent's working directory defaults to `/workspace`, which suits intermediate drafts. For a result that the shop wants back from a cloud sandbox, `/mnt/session/outputs/` is the place, because the Files API captures files written there. A working instruction reads: "Read `/mnt/session/uploads/catalog.csv`, correct the spelling, and write the result to `/mnt/session/outputs/catalog-fixed.csv`."